**A cost dashboard that fails under the Viewer role**

A dashboard that requests `GET /v1/organizations/analytics/cost` from Claude Models on Google Cloud (Anthropic managed) receives HTTP 403 if its identity has only `roles/claude.viewer`, and switching to `roles/claude.user` changes nothing. The cost route requires `costAnalytics.list`. Adding usage figures from `GET /v1/organizations/analytics/usage` or `GET /v1/organizations/usage_report/messages` requires a second permission, `usageAnalytics.list`. The predefined role that includes the pair is `roles/claude.admin`, granted on the Google Cloud project.